Four team leads at an online store were each asked to write instructions for an AI support assistant. One sent a paragraph, one a page of bullets, one a single sentence. Priya, who has to merge them, needs a shared shape.

She can borrow one from the routing example in the Claude Cookbook recipe "Basic workflows" (December 19, 2024), a Python sample that sends each ticket to one of several team prompts. Every route prompt there uses the same template: a role statement, five numbered guidelines, a line setting tone or style, and a trailing "Input: " label. The billing prompt shows it:

```python
"""You are a billing support specialist. Follow these guidelines:
    1. Always start with "Billing Support Response:"
    2. First acknowledge the specific billing issue
    3. Explain any charges or discrepancies clearly
    4. List concrete next steps with timeline
    5. End with payment options if relevant

    Keep responses professional but friendly.

    Input: """
```

The technical, account and product prompts fill the same slots. The recipe demonstrates concepts and is not production code.